A bakery chain's IT developer wants a grid with one row per plugin collection and columns for how far each Claude plugin extends. So far he guesses the collection from plugin names and the extent from descriptions.

Two fields in the Claude Enterprise Plugins API supply both axes. `marketplace_id`, prefixed `marketplace_`, identifies the marketplace holding the plugin, which is either one of the organization's marketplaces or a member's personal one. `reach` is `contained`, `privileged`, `remote`, or `null`. A plugin that declares an MCP server or a CLI is an example of `remote`, and `null` means unclassified, so it needs its own column.

`GET /v1/organizations/plugins`, with the `read:plugins` scope, returns both and can filter by `marketplace_id`. `reach` describes the served version, the one members get, not a newer unserved one. For an older version, the stored value can understate its reach.